When calls to Claude on Amazon Bedrock's `bedrock-mantle` endpoint must be signed with AWS SigV4, changing the base URL on the standard `Anthropic` client isn't enough, because that path supports only bearer tokens. Signing requires the SDK's Bedrock Mantle client, whose name depends on the language:

- Python and TypeScript: `AnthropicBedrockMantle`
- C#: `AnthropicBedrockMantleClient`
- Go: `bedrock.NewMantleClient()`
- Java: `BedrockMantleBackend`
- PHP: `MantleClient`
- Ruby: `Anthropic::BedrockMantleClient`
- Rust: `bedrock_mantle::Client`

```typescript
import { AnthropicBedrockMantle } from "@anthropic-ai/bedrock-sdk";

const client = new AnthropicBedrockMantle({
  awsRegion: "us-east-1"
});
```